The characters-per-token ratio describes how many characters of text one token, the smallest unit of a language model, represents. For Claude this ratio is not fixed: it depends on the model and on the language. On models that predate the newer tokenizer, a token represents approximately 3.5 English characters. That value does not describe Claude 4.7 and later models or Claude Mythos Preview, which use the newer tokenizer, and it is stated for English only.